**How to hand Cowork a first task, then teach it a team's processes**

Cowork, in Anthropic's words, is the mode of Claude that goes beyond chat. It is used to delegate real work that has multiple steps. Anthropic's webinar "Cowork Workshop: Foundations" covers a first task and then covers teaching Cowork how a team works. The outline below follows that order.

**Part 1: The first task**

The webinar lists four activities:

1. Install the desktop app.
2. Point Claude at a working folder.
3. Connect your tools.
4. Delegate a piece of work end-to-end.

The first three activities are preparation: an app, a folder, and connected tools. The fourth is the handover itself, in which the piece of work is delegated from start to finish.

**Part 2: The team's way of working**

Once a task can be delegated, the next topic is how Claude carries it out. The webinar names four means of teaching Cowork how a team works:

- global instructions
- projects
- skills
- plugins

All four are presented with the same purpose. They encode the team's processes, and Anthropic states the intended result to the user as "so Claude runs them the way you would."